**Worked example: projects and issues in a riv2025 demo build plan**

Suppose a project management application tracks projects and issues, and its author follows `prompts/BUILD_PLAN_TEMPLATE.md` from anthropics/riv2025-long-horizon-coding-agent-demo, the archived and unmaintained AWS re:Invent 2025 demo. The two entities appear in several places in the plan.

The layout comes first. The template calls for a monorepo with `shared/`, `frontend/`, `backend/` and `infrastructure/`, holding shared types and schemas, the client application, server-side handlers and IaC definitions (CDK, Terraform) respectively. The API contract's source of truth is `shared/`.

In `core_data_entities`, the author defines Project and Issue. Each one gets field names and types, a note on which fields are required and which are optional, relationships to other entities, default values and validation rules. Thoroughness matters here, the template says, because the demo's agent generates schemas, database access patterns, API handlers and UI forms from these definitions.

Next is `api_contract`, which the template calls the most important part for preventing contract mismatches between frontend and backend. Its example directory structure fits this application:

```
shared/
  src/
    schemas/
      project.ts    - ProjectSchema, CreateProjectRequest, etc.
      issue.ts      - IssueSchema, CreateIssueRequest, etc.
    types.ts        - Re-exports all types
    index.ts        - Package entry point
```

Alongside the structure, the author writes a schema for each entity, request and response types for each endpoint, and a route map giving method, path, request type and response type.

Storage goes in `database_design`. On DynamoDB the author gives table name, partition key, sort key, GSIs and access patterns, and a single-table design gets a PK/SK pattern per entity, such as `PK=PROJECT#id, SK=ISSUE#id`. A SQL version would list tables, columns, relationships and indexes instead of keys.